**Choosing a Claude SDK language for the fullest streamed fallback**

Three languages do more when a streamed request is refused. Python, Go, and PHP retry even if the refusal brings no credit token (the value sent along on a retry), as long as no output has arrived yet. They also honor every field in the fallback entry, including `output_config` and `thinking`. TypeScript, C#, Java, and Ruby hand that tokenless refusal back to the caller, and their streamed retries take only `model` and `speed` from the entry. All of this describes the client-side refusal fallback middleware, currently a beta.